**When I respond to a Safety Case, do I just copy its `policy_categories` into my response?**

Send the categories that your team confirmed, which depends on your `determination`. In Enterprise Frontier Safeguards (beta), the response file is the JSON in which you report what you found when investigating a Safety Case, a set of messages sent to you by Anthropic.

With `violation`, `policy_categories` must contain one to four values, none repeated. Choose them from the Safety Case's own `policy_categories`, or use `other` when none fits:

```json
"determination": "violation",
"policy_categories": ["cyber"]
```

With `no_violation`, either omit the field or send an empty list. Copying the case's categories into a `no_violation` response would break the rules and leave the file invalid.